Attachments listed for a project by the Claude Compliance API arrive in chronological order of their `created_at` value, and two attachments with the same `created_at` are ordered by `id`. Files and project documents share one array, as `ProjectFile` and `ProjectDoc` objects. In the List project attachments response, that array is `data`. Beside it are the boolean `has_more`, which reports whether records remain, and `next_page`, a pagination token that is either a string or null.